**Q: My blocking Java pipeline uses `flatMap` to pull text out of Claude's stream events. Where in the chain does the accumulator go so it still sees everything?**

Add it with `Stream.peek()` directly after `stream()`, ahead of the `flatMap` steps. In the Anthropic Java SDK, `MessageAccumulator` is the helper that collects streamed events into a `Message`, and `peek` hands it each event while the rest of the pipeline prints the text deltas (the pieces of text as they arrive):

```java
MessageAccumulator messageAccumulator = MessageAccumulator.create();

try (StreamResponse<RawMessageStreamEvent> streamResponse =
         client.messages().createStreaming(createParams)) {
    streamResponse.stream()
        .peek(messageAccumulator::accumulate)
        .flatMap(event -> event.contentBlockDelta().stream())
        .flatMap(deltaEvent -> deltaEvent.delta().text().stream())
        .forEach(textDelta -> IO.print(textDelta.text()));
}

Message message = messageAccumulator.message();
```

`createParams` is your `MessageCreateParams`. Call `message()` after the stream has finished, as shown.